**`incomplete_content` versus `"incomplete": true`**

`incomplete_content` and `"incomplete": true` are the two ways that Resumable Messages (Claude API, beta) reports a block cut off by a pause. The first is a response field that lists the block from its start. A stream leaves that field unfilled and flags the block on its closing event instead:

```sse
event: content_block_stop
data: {"type": "content_block_stop", "index": 1, "incomplete": true}
```

The SDK's streaming helpers act on this by moving the block out of `content` and into `incomplete_content`. Code that parses the stream itself must leave the block out of `content`.